# Five Misreadings of an Enterprise Frontier Safeguards Approval

An **Approved** status in the Verification Portal, Anthropic's site for applying to programs, is easy to overread. Enterprise Frontier Safeguards (EFS) is in beta, and each belief below is wrong.

**"We're approved, so EFS is running."** Approval gives eligibility and nothing more. EFS stays off until the company has accepted the terms and set up a workspace.

**"Enterprise Data Controls comes with its own terms."** On Claude Platform, one set of terms serves both EFS and Enterprise Data Controls. The company confirms the program requirements as it accepts, and it can't withdraw the acceptance on its own afterward.

**"Accepting the terms always means supplying a storage bucket."** A Claude Platform company that accepts them solely for Enterprise Data Controls needs no bucket of its own.

**"The exemption depends on accepting the terms."** The data retention exemption lets an organization that already has Legacy zero data retention (Legacy ZDR) use supported Covered Models, the models that require data retention, under Legacy ZDR. On Claude Platform, eligible organizations marked **Internal use** get it whether the terms are accepted or skipped. An organization with HIPAA readiness turned on isn't covered. A company with no use for EFS or Enterprise Data Controls can leave the terms for now and accept them at a later date.

**"A data retention error shows that we lack the exemption."** The same error comes back when the requested model is one that the exemption doesn't support. The result is informative only when the request names a supported Covered Model and comes from a Legacy ZDR workspace in an internal use organization.